**Quality Checklist: frontmatter and navigation links**

The Quality Checklist in the data-context-extractor skill, from the data plugin in Anthropic's anthropics/knowledge-work-plugins repository, lists what Claude should verify before delivering a generated data analysis skill. Two of its items concern SKILL.md, the generated skill's main file. One is that SKILL.md has complete frontmatter, meaning the name and description fields. The other is that the reference files are linked from the navigation section of SKILL.md.